**Why an older Azure key can fail Claude's CMEK verification**

Pointing Claude at a key that was in Azure Key Vault before you started customer-managed encryption key (CMEK) setup is allowed, but two things have to be true of it. Its type must be supported (hardware-protected 256-bit AES, or RSA of at least 3072 bits). It also needs a tag tied to your Anthropic organization, and verification fails without one. That tag is the organization tag, `anthropic-org-<ORGANIZATION_UUID>=true`, filled in with the lowercase organization UUID.